# Code Review: Version Handling in an MCP Client over Streamable HTTP

The change under review adds Model Context Protocol (MCP) version `2026-07-28` to a client that uses the Streamable HTTP transport. The client's first request carries this field:

```json
"_meta": {
  "io.modelcontextprotocol/protocolVersion": "2026-07-28"
}
```

Later requests omit that key, and all requests send this header:

```
MCP-Protocol-Version: 2025-11-25
```

**Comment 1: the key is missing from later requests.** Declaring the version once resembles the handshake-based revisions, `2025-11-25` and earlier. In `2026-07-28`, every request declares its version with `io.modelcontextprotocol/protocolVersion` in `_meta`, and the server accepts or rejects each one independently. Please add the key to all requests.

**Comment 2: the header disagrees with `_meta`.** On Streamable HTTP, `MCP-Protocol-Version` carries the same value that `_meta` declares. It should read:

```
MCP-Protocol-Version: 2026-07-28
```

**Comment 3: skipping `server/discover` is acceptable.** The author asked whether the client has to call `server/discover`, since it is a mandatory RPC. Calling it is optional for a client, which may send any request directly as long as it handles a version error if one comes back. I would still consider it if we want to pick a version up front, because one request returns the server's supported protocol versions, its capabilities and its identity.

**Comment 4: older servers need separate attention.** If the stale header was left in to serve handshake-based servers, follow the specification's Backward Compatibility guidance, which covers interoperability with servers and clients on `2025-11-25` and earlier.